The `priority` service tier needs special handling in Anthropic's Usage and Cost Analytics API: rows with this tier show a token cost of zero. When effective Claude API rates are derived by dividing amounts from `/v1/organizations/analytics/cost` by token counts from `/v1/organizations/analytics/usage`, the `priority` rows must be dropped. Grouping both reads by `service_tier` separates those rows from the other tiers so that they can be excluded before the division.